**Q: I keep re-explaining my job and my accounts to Claude Cowork every time I hand it a task. What actually sticks from one task to the next?**

The context you set up on purpose is what reliably carries over in Claude Cowork, and it comes in two layers. Global instructions are a brief about you that applies to every Cowork session. Projects are workspaces for one stream of work, and inside a project Claude automatically builds memory from the conversations you hold there. The usual order is to write global instructions first, then add a project whenever you notice a piece of work coming back again and again. In your case, the description of your job belongs in global instructions, and each account can become a project.